A logician fears that a dozen workers could spend a round trying to prove a lemma that is simply false. The `/math-proof:siege` skill of the math-proof plugin builds in a test for this during escalated rounds, from ESC_ROUND on. Its judge reduces the goal to proved results plus one missing statement and sends most queries at that statement. In the first round a missing statement is posed, and again whenever its wording has changed, one of those queries instead tries to refute it exactly as stated. The worker may do this by an explicit construction, or by deriving from the statement something known to be false. Like the others, it is an attempt query whose first line is 'kind: attempt'. If the refutation succeeds, the judge corrects the statement and re-derives the chain, or records the line as dead.